A lost phone or laptop should be logged out of Claude when you have bank, credit card, loan or investment accounts linked through Personal Finance. That feature is in beta for US users on Pro, Max and Ultra plans and runs on the web, Claude Desktop, Claude for iOS and Claude for Android. The way to log the missing device out is to manage your active Claude sessions.